Triggering an AI-pentest, running DAST (dynamic application security testing), creating a ticket, asset, project or vulnerability, and changing the status of an issue are treated as the most common Conviso Platform writes by one Claude marketplace plugin. For these actions an MCP (Model Context Protocol) client gets curated shortcuts, offered in addition to a generic mutation engine. The plugin that supplies those shortcuts is the Conviso MCP Server.